Content blocks in a Messages API response each have a type, and for Claude Opus 5.6 (`claude-opus-5-6`) the type is what code should select on. A block's position isn't a safe guide, because `thinking` blocks can come before any text. In the Python SDK, where `response` is the result of `client.messages.create`, this loop passes over thinking and prints the text:

```python
for block in response.content:
    if block.type == "text":
        print(block.text)
```